**The targets for the Model Context Protocol's Governance Working Group look pretty modest to me. Are they final, and how would I notice if they changed?**

They are modest on purpose, and they may change. The MCP Governance Working Group charter is a v0.1 document that is expected to be revised as the group coalesces. Its success criteria, such as applying the decision-recording convention to at least 3 recorded meetings, are deliberately conservative for that version. To follow changes, check the charter's Changelog, a dated table at the end of the charter. Revisions to the success criteria are tracked there, and all amendments to the charter are recorded there as well.